Memory stores, the workspace-scoped text collections that persist across Claude Managed Agents sessions, are in public beta under the `agent-memory-2026-07-22` header. In Python they are reached through the `client.beta.memory_stores` namespace, whose calls send that header automatically. Not every installed SDK version includes the namespace. When it is absent from the client, the remedy is to upgrade to the latest SDK release, which provides the memory store methods.